`cma-server-keys` is the Kubernetes Secret that takes the SMTP password for self-hosted Claude Managed Agents. Use the name in `server.secretName` instead if that is set; names also differ when the values file has `earlierNames: true`. Run this line alone, type the password and press Enter, which keeps it out of shell history:

```bash
IFS= read -rs SMTP_PASSWORD
```

Next, patch the Secret. Its other keys are preserved, and `patched` is printed on success.

```bash
[ -n "$SMTP_PASSWORD" ] && printf '{"data":{"CMA_MAIL__PASSWORD":"%s"}}' "$(printf %s "$SMTP_PASSWORD" | base64 | tr -d '\n')" \
 | kubectl -n cma-server patch secret cma-server-keys --type merge --patch-file /dev/stdin
unset SMTP_PASSWORD
```